**Migration note: moving a product catalog PDF from base64 to the Files API (Python SDK)**

Our shop assistant asks `claude-opus-5-6` about one catalog many times a day through the Claude Messages API. The first version read the file, encoded it and placed it in a `document` content block, which is the block type that carries a PDF:

```python
import base64

with open("document.pdf", "rb") as f:
    pdf_data = base64.standard_b64encode(f.read()).decode("utf-8")

document_block = {
    "type": "document",
    "source": {
        "type": "base64",
        "media_type": "application/pdf",
        "data": pdf_data,
    },
}
```

With a base64 source, the whole encoded catalog rides along in the request itself. The Files API is meant for PDFs that get reused and for cases where the encoding overhead is unwanted, and both descriptions match our catalog. The new version uploads the binary file and refers to it by ID:

```python
import anthropic

client = anthropic.Anthropic()

with open("/path/to/document.pdf", "rb") as f:
    file_upload = client.files.upload(file=("document.pdf", f, "application/pdf"))

message = client.messages.create(
    model="claude-opus-5-6",
    max_tokens=1024,
    messages=[
        {
            "role": "user",
            "content": [
                {
                    "type": "document",
                    "source": {"type": "file", "file_id": file_upload.id},
                },
                {"type": "text", "text": "Which tents are listed for four people?"},
            ],
        }
    ],
)
```

Three details changed. The source type went from `"base64"` to `"file"`, the `media_type` and `data` fields gave way to `file_id`, and the string `"application/pdf"` now appears in the upload tuple. The file is opened in `"rb"` mode in both versions.

Check the platform before copying this change. Amazon Bedrock, including bedrock-runtime, and Claude Models on Google Cloud (Google managed) accept base64 sources only. On Microsoft Foundry, `file_id` sources need a Hosted on Anthropic deployment.